An engineer at an online furniture shop pastes a startup script into a team chat to ask for help. The script contains the string beginning `sk-ant-oat01-` that their catalog-cleanup worker uses. A colleague suggests asking Anthropic to kill it right away.

That string is the environment key of a Claude Managed Agents (beta) self-hosted sandbox: `ANTHROPIC_ENVIRONMENT_KEY`, the credential for one environment's work queue. Anthropic cannot fast-revoke a leaked environment key. Keeping the key safe and rotating it are duties of the operator, meaning the team that runs the worker.

The team should treat the chat message as an exposure and rotate the key. Environment keys are generated in the Console, on the environment page, with "Generate environment key". From then on, the key belongs in a secrets manager instead of a script.